The Render plugin is an entry in the Claude plugin marketplace on claude.com. According to its listing, the plugin is for deploying, debugging and monitoring applications on Render. Those three tasks make up its stated scope: putting an application onto Render, working out problems with it, and keeping watch on it.